**We want to pick "Block unmanaged apps" in Claude's Mobile app restriction setting so that staff use only Claude for Intune. Anything to check before we do?**

Set up Claude for Intune first. It is available for iOS on Enterprise plans and has to be set up before people can use it. Block unmanaged apps blocks Claude for iOS, Claude for Android and Claude in mobile browsers, so without Claude for Intune your users are left with no mobile app at all.

Two browser behaviors matter once the option is on. Users can still sign in to Claude for Intune through their browser. However, links to Claude that open in a browser from Claude for Intune are blocked.